**`client.beta.environments.create`**

`client.beta.environments.create` in the Claude Python SDK creates an environment for Claude Managed Agents, the container where an agent's tools execute. Its `config` sets the environment type and the networking mode. For an agent that needs no outbound network, the type `anthropic_cloud` pairs with networking of type `limited`:

```python
environment = client.beta.environments.create(
    name="otel-cookbook",
    config={"type": "anthropic_cloud", "networking": {"type": "limited"}},
    betas=BETAS,
)
```

`BETAS` holds the values for the `betas` parameter. The resulting `environment.id` is what a session takes as `environment_id`.